**I'm adding a secret through the Claude Console and my client posts it as a form field. Anything to tick before saving?**

Turn on body injection in the Console form. Environment variable vault credentials for Claude Managed Agents (beta) that are created in the Claude Console have header injection only unless you enable the body too. The sandbox holds an opaque placeholder instead of the secret, and with the body disabled, a placeholder in a form-encoded token request goes out as literal text. The service then refuses it with its own authentication error.

If the credential is already saved, there's no need to recreate it. Update it with:

```json
{"injection_location": {"body": true}}
```

Updates to `injection_location` merge per field, so header injection stays enabled after this change.